Jonas ran `/compact`, saw the cache get rewritten, and wondered why his "cache miss" counter stayed where it was. In the `prompt_cache` object that Claude Code v2.1.251 or later gives a status line script on stdin, `misses` counts only requests that re-processed content the cache already held. The threshold is more than 5% and at least 2,000 tokens of what the request could have read from cache, with no compaction or tool-result clearing to explain the shortfall in cache reads. Rebuilds that followed a compaction or a clearing of old tool results go into `expected_rebuilds`, which is where his rewrite was recorded. He can print both counters side by side:

```bash
input=$(cat)
echo "$input" | jq -r '"misses: \(.prompt_cache.misses // 0) rebuilds: \(.prompt_cache.expected_rebuilds // 0)"'
```